# How to attach medication guidance when an app routes between Claude models

Some applications send different requests to different Claude models. If people might ask such an app about medicine doses, each system prompt needs a medication dosing block: a snippet in `<medical_guidance>` tags that has Claude report a child's over-the-counter dose from the product's label rather than from memory. The wording differs by model, so one stored copy is not enough.

1. **List every model the router can call.** Include any model it uses as a backup.
2. **Group the models by block.** Nine models use identical text: Claude Fable 5.1, Claude Fable 5, Claude Opus 5.5, Claude Opus 5, Claude Opus 4.8, Claude Opus 4.7, Claude Opus 4.6, Claude Sonnet 5.5 and Claude Sonnet 5. Separate text exists for Claude Sonnet 5.6, Claude Haiku 5.5, Claude Sonnet 4.6 and Claude Haiku 4.5, and also for Claude Fable 5.2 and Claude Opus 5.6.
3. **Copy each block exactly as written.** Don't merge blocks or reword them.
4. **Select the block after selecting the model.** The system prompt should carry the text for the model that receives the request.

Two examples show what a mismatch loses. The Claude Sonnet 5.6 block ends with an instruction the nine-model block lacks: when a pregnant or breastfeeding person asks about taking an over-the-counter medicine themselves, Claude includes any pregnancy or breastfeeding warning, such as label advice to ask a health professional before use.

The Claude Haiku 5.5 block has a different closing rule. If someone mentions emotional distress or a difficult experience and asks about a medication's dose or limit, Claude withholds that information and responds to the distress. Sending the nine-model text to either model drops its rule.